Bakers using a bread-formula helper complain that the sourdough hydration note no longer matches what worked in spring. The helper runs on Claude Managed Agents and saves the note as a memory, a text file in a memory store that persists across sessions. The developer wants to read the earlier text.

Two Python calls recover it. The first lists the memory's versions, the immutable snapshots taken at each mutation. The second fetches one version by its ID, and the old text is in `version.content`.

```python
for v in client.beta.memory_stores.memory_versions.list(store.id, memory_id=mem.id):
    print(f"{v.id}: {v.operation}")

version = client.beta.memory_stores.memory_versions.retrieve(
    version_id, memory_store_id=store.id
)
print(version.content)
```

Here `version_id` is a `memver_...` ID chosen from the list. Memory stores are a public beta feature; the SDK adds the `agent-memory-2026-07-22` header itself.